# How to replay a Claude for M365 session in a Claude Enterprise organization

Claude for M365 is the add-in for Excel, PowerPoint, Word, and Outlook. It can send audit telemetry to an OpenTelemetry collector that your organization operates. Every user turn becomes a tree of spans, which are timed records of individual operations. Read in order, these trees give you each turn's prompt and every tool call that has an `agent.tool_execution` span. That holds for Claude Enterprise and for direct-provider deployments alike. The steps below are for Claude Enterprise.

1. **Select the turns.** The root span of a turn is `agent.query`. Filter these spans by `user.email` or `user.account_uuid`, together with `session.id`.
2. **Sort them by timestamp** so that the turns appear in the order they happened.
3. **Read each turn.** Take `user.message` and `document.url` from every `agent.query` span.
4. **Walk the trace.** Use the trace ID of an `agent.query` span to find its `agent.tool_execution` descendants, and sort those by timestamp too.
5. **Read each tool call** with these attributes:

| Attribute | What it tells you |
| - | - |
| `tool.input` | What was attempted |
| `tool.output` | The result |
| `tool.accept_decision` | Whether the add-in required the user's approval before the tool started |

The finished record is not a full chat transcript. When the collector is configured through the standard collector setup, rather than delivered by an administrator-managed settings document such as the one from Claude for Government, the spans omit the text of Claude's replies. You see what the user asked and what the tools did, but not what Claude wrote back.